The finance plugin's variance-analysis skill, in Anthropic's knowledge-work-plugins repository, lists six anti-patterns to avoid when explaining a variance. One is the circular explanation, such as "Revenue was higher than budget due to higher revenue". Another is the vague one, such as "Expenses were elevated this period". The list also covers citing "timing" without saying what was early or late and when it will normalize, citing "one-time" without explaining the item, attributing a material variance to "various small items" when it must be decomposed further, and focusing only on the largest driver while ignoring offsetting items.